The Description-Discernment loop is the means of refining results taught in "AI Fluency: Framework and foundations," a course on Claude Academy. Its name joins two of the four competencies in the 4D framework, the other two being Delegation and Diligence. Learners are taught to evaluate three things critically (the outputs of an AI, its processes, and its behavior) and to improve results through the loop.